`[Text from file ...]` entries are extra `text` items that normally close a `tool_result` block in Compliance API remote session transcripts (Claude Enterprise only). They appear because, in some organizations, Claude can pass connector text through a file instead of writing it in the conversation. `[Text from file sha256:<hash>:<path>]` heads text sent to a connector, while `[Text from file <path>]` heads a connector result that was saved. Scan both tool inputs and tool results. The entries can be missing, and local session transcripts, which cover sessions on users' machines, don't include them.